**New to the Claude API: am I paying for my system prompt every single time?**

*Each call sends identical instructions and tool definitions, and my input bill keeps growing. Is there a fix?*

Prompt caching is the lever for exactly this shape of cost, where the same system prompt and tools get re-billed call after call. Begin with automatic caching. Move to an explicit breakpoint, a marker you place yourself at the end of the static prefix (the unchanging opening part of the request), in two situations: when many independent conversations share that prefix, or when layers of the prefix change at different rates. Caching counts as a free win because it lowers what you pay without lowering output quality, so apply it before tradeoffs like effort or model choice and leave it on permanently.